**Q: We're consolidating S3 buckets next quarter. If I retire the one behind our EFS workspace, does EFS just keep running without it?**

It doesn't. On Claude Platform on AWS, Enterprise Frontier Safeguards (EFS, in beta) depends on customer-owned storage, and that choice is only partly reversible. You may change to a different bucket, but if you stop using your bucket altogether, the workspace comes off EFS. For your consolidation, that means changing the bucket instead of simply dropping it. Also keep the merge from going too far: plan to use the bucket with one Anthropic organization only, so don't design a single consolidated bucket for several organizations.